**Q: Should every workaround we built for Claude Opus 4.8 be carried over to Claude Fable 5, just to be safe?**

Review them instead of copying them wholesale. Claude Fable 5 is generally more capable than prior models on almost all tasks, and a gain of this size is a good reason to re-evaluate which instructions, tools, and guardrails are still needed.

The review runs in the other direction as well. Claude Fable 5 differs behaviorally from Claude Opus 4.8 in several ways, so prompts or scaffolding (the harness and tooling around the model) might need updates. Longer turns are one example: hard requests at higher effort settings can run for many minutes, which calls for adjusting timeouts, streaming, and progress indicators before migrating.